**Q: What formats does legal-builder-hub accept for the verification date and the window?**

In the legal-builder-hub plugin from Anthropic's claude-for-legal repository, `last_verified`, the date on which the author last confirmed a skill's bundled references, must be an ISO 8601 date in the form `YYYY-MM-DD`. A future date is treated as `unknown`.

The `freshness_window` field, which says how long that verification is good for, must be written as `N days`, `N months` or `N years`. N has to be a positive integer no greater than 120. This pair in `SKILL.md` frontmatter fits both shapes:

```yaml
last_verified: 2026-04-15
freshness_window: 6 months
```

A value outside these shapes is ignored, replaced with `unknown` and surfaced as a finding at install.